**File digests (MCP Skills extension)**

A file digest in the MCP Skills extension (`io.modelcontextprotocol/skills`) is the SHA-256 value that a server publishes in a skill's manifest, the list of files in the skill entry. A matching digest establishes that the file a host read is consistent with that manifest. It does not establish trust in what the skill says, and hosts treat skill content as untrusted input even when every digest matches.